The `max_iterations` cap of an Outcome in Claude Managed Agents (beta) limits the loop in which a grader agent reviews the artifact and the writer agent revises it. How runs end relative to that cap is a diagnostic. If every run reaches it and the grader finds the same kind of issue each time, the writer cannot act on the feedback, and you are paying for iterations that do not converge.